**Q: What changes in a limit-reading script when it targets Claude Models on Google Cloud (Anthropic managed)? Right now it hits `https://api.anthropic.com` with an Admin API key.**

Two things change: the address and the credentials. On Claude Models on Google Cloud (Anthropic managed), you can call the Rate Limits API endpoints that read limits, using that platform's base URL in place of `https://api.anthropic.com` and that platform's credentials in place of the Admin API key. Note the scope of this. The Rate Limits API can also set and clear a workspace's limits, but what's offered on this platform is the endpoints that read limits, which is what your script uses.